**Q: Why would a service account key succeed at a sensitive Claude Admin API request where a Console Admin API key fails? Both are just keys.**

They differ in ownership. A Console Admin API key doesn't belong to a user or service account, unlike a personal key or service account key. Because of that, turning on **Allow API keys to perform sensitive actions** in the Claude Console leaves some requests closed to it:

- Setting a workspace's External Storage or human review
- Adding, changing, or deleting an OpenTelemetry destination, or changing which workspaces it covers
- Sending the `data_controls` requests

Use an access token for these. Where a tool accepts only an API key, a personal key or service account key that's scoped to the organization is the alternative, and the setting must be on for it to work.